Yuki administers her studio's Claude organization. The game engine team wants automatic help on every pull request, the tools team wants help on unfinished drafts too, the website team wants help on request, and an archive repository should be left alone.

PR Steward, which pushes commits to address review feedback and attempts to fix failing checks and merge conflicts, has a start setting for each repository. Yuki goes to **Organization settings > Claude Ship**, clicks **Edit** beside a repository, and opens the **Steward** menu. It has four options:

* **On** for the engine team
* **On (including drafts)** for the tools team, which behaves like **On** and also covers draft pull requests
* **Manual (@claude steward)** for the website team
* **Off** for the archive, where PR Steward doesn't start

Changing these settings takes an Owner role or the Claude Ship Admin permission.